**Telling the gateway's `aws` commands where to build**

Provisioning Claude apps gateway for Claude Code on AWS requires a region, an account, a VPC, and two private subnets in different Availability Zones. The example's commands take these from exported environment variables. A US region that serves your Claude models on Bedrock, such as `us-east-1`, goes in `AWS_REGION`. The output of `aws sts get-caller-identity --query Account --output text` goes in `ACCOUNT_ID`. The VPC's ID goes in `VPC_ID`, and the subnet pair goes in `PRIVATE_SUBNETS`:

```bash
export PRIVATE_SUBNETS="<subnet-id-a> <subnet-id-b>"
```